The operations manager at a small furniture workshop wants to map how an order travels from the first customer call to delivery. He prefers a rough, whiteboard look over a polished chart, and he expects to change the drawing himself once he sees it.

With the official Excalidraw MCP app, listed as the Excalidraw plugin in the Claude marketplace, he can ask Claude to create hand-drawn style diagrams using Excalidraw. According to the listing, the app comes with smooth viewport camera control, which concerns the view onto the drawing, and with interactive fullscreen editing, which lets him work on the diagram at full size.

He first adds the plugin with the "Add to Claude" link on its marketplace page. Then he describes the order steps and asks Claude for a hand-drawn style diagram of them in Excalidraw, and he uses fullscreen editing to make his changes.